GitHub asks for required checks a second time on a merge queue's own commit, so the pull request review crew in anthropics/claude-quickstarts (`pr-review-crew`) needs a way to answer for `review-crew / people` there. The answer is a pass only when the pull request already passed its people check, on that same head, from that same app. Anything else is a failure, which removes the pull request from the queue with a reason; a fork's pull request, or one whose people check does not carry the crew's title, is always failed. This is the workflow's queue job, which sets nothing in observe mode.